The `slack-messaging` skill, included in the partner-built Slack plugin in anthropics/knowledge-work-plugins, gives advice on tone and audience. A message's tone should match its Slack channel, and the skill's example is that `#general` is usually more formal than `#random`. For announcements it recommends a clear structure in three parts: context, key info, call to action.